**Do I have to call something to allocate a thread ID before sending the first message on a Claude message thread?**

There is no separate setup call. The first request creates the thread: send it to `POST /v1/messages` as you would without a thread, with the full `messages`, `system` and `tools`, and add the `thread` field. Include the beta header `message-threads-2026-08-12`.

```json
{
  "model": "<model id>",
  "max_tokens": 1024,
  "system": "You help plan hiking trips.",
  "messages": [{"role": "user", "content": "Suggest a two-day route."}],
  "thread": {"type": "create"}
}
```

The API stores the conversation, including Claude's reply, under the response `id`. Save that `id`, since the next request refers to it as `previous_message_id`. Storage is best-effort, and no response confirms it, so keep your own copy of the messages too.